**Which Claude model had which price in August 2026**

A price of $1 per million input tokens and $5 per million output tokens belonged to Claude Haiku 4.5 in August 2026. In the same month, $2 for input and $10 for output was the listing for Claude Sonnet 5, while $5 for input and $25 for output was the listing for Claude Opus 5. Treat these numbers as a record of that month, and look up current rates on Claude's pricing page.